Directory sync is switched off at a camping gear maker, yet the home-built checklist of Claude Enterprise security settings shows a tick beside it. The checklist reads a single field per control.

That field is `rating` in the Compliance API Security posture response (`GET /v1/compliance/organizations/{organization_id}/security_posture`), and it summarizes more than one situation. Any control with an accepted risk in effect is rated `passed`, so `passed` does not prove that the recommended value is met. The `status` field gives the reason: `failed_check_accepted_risk` on an automatic control, or `attested_accepted_risk` on a manual one. A `descriptive` rating can conceal something too, namely a control that could not be read, whose `status` is `not_evaluated`.

```python
for c in posture["controls"]:  # parsed JSON response
    if c["status"] in ("failed_check_accepted_risk", "attested_accepted_risk"):
        print(c["display_name"], "- passed through an accepted risk")
    elif c["status"] == "not_evaluated":
        print(c["display_name"], "- could not be read")
```